The Bota plugin on the Claude marketplace is read-only. Through it, Claude can search, read and play the user's Bota recordings, but it can't change, share or delete them. The plugin's listing also states that Claude reads recordings only when the user asks about them.